*I heard Section got hooked on Claude because of a board meeting. What happened there?*

In August 2023, Section CEO Greg Shove and COO Taylor Malmsheimer were getting ready for a board meeting and ran a spontaneous test. They uploaded the board materials to several AI platforms and asked each one to role-play as a board member, offering likely questions and feedback. Once the real meeting was over, they checked their notes against what Claude had predicted. Malmsheimer's account in Anthropic's case study is that "Claude identified 92% of the feedback the board brought up." She also said, "Claude blew us away." The 92% figure is her own comparison from that one meeting.